# Design note: autonomy and oversight in Claude Cowork

Claude Cowork is the mode in which a user delegates a job to Claude and reviews the finished result. Its design pairs features that let work proceed without constant attention with features that keep the user in charge.

## What lets the work run

The foundation is the agentic engine that also powers Claude Code. It is a loop through which Claude makes a plan, acts across tools and checks its own output. In Cowork that loop operates on the user's files and apps, where Claude Code would apply it to a codebase.

Two further abilities, neither of which Claude Chat (the conversational mode) offers, extend what can be handed off:

- **Concurrency.** A task made of independent parts, such as researching five companies or checking each contract in a folder, has those parts run at the same time and not in sequence.
- **Scheduling.** The user can set a schedule for a task, and the recurring work then happens without anyone having to start it.

## What keeps the user in control

Cowork provides three forms of oversight:

1. **Visibility.** Claude's actions appear in the sidebar.
2. **Interruption.** At any point the user may stop the work and send it in a different direction.
3. **Approval.** Claude requests permission ahead of anything consequential. Examples are sending an email, posting a message and modifying a file outside the working folder.

A user researching five companies, for instance, can see the actions in the sidebar, redirect the work if one company was misidentified, and approve an email of the findings before it is sent.